**What to collect before connecting an unlisted API to Claude Tag**

A personal login is the wrong credential for connecting a service to Claude Tag by hand. Get an API key, token, or OAuth client that belongs to a service account instead. Note the host that the API runs on, such as `api.example.com`, and find out which header or flow it uses for authentication; the service's own API authentication docs answer that and point to the right credential type. These three items are what Claude Tag's custom connector requires.